`displayName` and `author.name` in a plugin's `plugin.json` manifest must be written in one writing system for the Claude plugin directory, with no look-alike letters and no invisible characters. Breaking the rule blocks submission until the values are fixed and validation runs again in the developer portal. This finding has no title in the validation report, which states the rule in words instead. These values meet the rule:

```json
{ "displayName": "Acme Weather", "author": { "name": "Acme" } }
```